**Resuming a session after a single-shot call**

Resuming a session is how an application follows up on a Claude Agent SDK single-shot call. A single-shot call is one where `query()` receives one prompt string and ends after Claude's answer. Once it has ended, the follow-up goes in a new call, and that new call resumes the session that the earlier one used.